Luis wrapped two calls from his Claude Code mod in `try` and `catch` to notice refusals after a user presses Esc. The `catch` fires when the mod runs a command, yet refused prompts pass through unnoticed.

The two mods API calls report a refusal differently. A refused `$.prompt.submit` resolves with `{ drop: '<reason>' }` and queues no prompt, so Luis has to read `drop` on the result. A refused `$.command.run` rejects, with an error whose message ends with the reason, so he catches the error and tests its message.

```javascript
const stopped = 'the session was stopped and nobody has sent input since'

// For $.prompt.submit
const result = await $.prompt.submit({ text })
const promptRefused = (result?.drop ?? '').includes(stopped)

// In the catch block around $.command.run
const commandRefused = String(error?.message ?? error).includes(stopped)
```

That string is the reason given after an interruption. Either call can be made again from a `turn.complete` hook.